**Memory versions (`memver_...`)**

A memory version is an immutable record created by every mutation to a memory in a Claude Managed Agents memory store, the beta feature that carries agent information across sessions. Its ID has the form `memver_...`. The version endpoints serve three purposes: auditing who changed what and when, inspecting or restoring a prior snapshot, and scrubbing sensitive content out of history with redact. In the Python SDK, `client.beta.memory_stores.memory_versions` provides `list`, `retrieve` and `redact`.